**`claude-opus-5-5` in a List Models response**

`claude-opus-5-5` is the `id` of the model shown in Anthropic's example response for the Claude API's List Models endpoint, `GET /v1/models`. Its `display_name`, the human-readable name, is "Claude Opus 5.5". The same entry gives `line` as `opus`, `lifecycle` as `active` and `type` as `model`. These fields, with the rest of the object omitted, look like this:

```json
{
  "id": "claude-opus-5-5",
  "display_name": "Claude Opus 5.5",
  "lifecycle": "active",
  "line": "opus",
  "type": "model"
}
```